**A 404 from code that calls Claude Instant**

When the Messages API on the Claude API returns a 404 `not_found_error` to code written for Claude Instant, check the model ID. Requests to retired models, meaning models that Anthropic no longer makes available, always fail. Claude Instant reached retirement on November 6, 2024, and no version of it outlasted that date. The affected IDs are `claude-instant-1.0`, `claude-instant-1.1` and `claude-instant-1.2`.